**Q: I saw something called Windsor.ai in the Claude marketplace. What is it?**

Windsor.ai is a plugin listed in the Claude marketplace at claude.com/marketplace/plugins/windsor-ai-connector. According to its listing, it lets a user ask Claude about data from 350+ sources in a single chat and then make changes to campaigns, posts and listings. The plugin therefore does two jobs: reporting on marketing and business data, and acting on the connected accounts. Sources named at the top of the listing include Instagram, Meta Ads, Google Ads, Google Analytics, Google Search Console, Google Business Profile, YouTube, TikTok and LinkedIn.